**The Ktor `HttpClient(CIO)` in the Kotlin MCP weather server**

`HttpClient(CIO)` is the Ktor client through which the Kotlin Model Context Protocol (MCP) weather server tutorial queries the National Weather Service API. Its `defaultRequest` block sets the base URL, two headers and the content type, and it installs `ContentNegotiation` for JSON with unknown keys ignored:

```kotlin
val httpClient = HttpClient(CIO) {
    defaultRequest {
        url("https://api.weather.gov")
        headers {
            append("Accept", "application/geo+json")
            append("User-Agent", "WeatherApiClient/1.0")
        }
        contentType(ContentType.Application.Json)
    }
    install(ContentNegotiation) {
        json(Json { ignoreUnknownKeys = true })
    }
}
```